Kofi likes a tidy Slack channel. He deleted his opening request to Claude after spotting a typo, even though the thread had several replies and Claude had already pushed some code. Then the work stopped.

In Claude Tag, Claude working inside Slack channels, deleting a thread's first message makes Claude stop working there and closes the session bound to that thread. This happens whether or not the thread has replies. Anything Claude already pushed or posted persists, so Kofi's pushed code remains. To pick the task back up, he starts a new thread with a fresh `@Claude` message stating what is left to do.

The deletion also does not wipe the record. Closing archives the session rather than deleting it, so its transcript, including the message Kofi deleted, stays with the channel's Claude data until that data is deleted.